Context editing and compaction were configured differently for the two jobs in Anthropic's context lifecycle measurement on Claude Sonnet 5. Context editing kept the three most recent tool uses. On the 20-issue triage job it cleared at least 2,000 tokens once the prompt passed 20,000 tokens, and on the long variant it cleared at least 40,000 once the prompt passed 50,000. Compaction triggered at 50,000 input tokens on the 20-issue job and at 80,000 input tokens on the long one.